**Loading and configuring a Zoom Virtual Agent campaign in an iOS app**

To bring Zoom Virtual Agent into an iOS app, the app has to load the campaign and inject its SDK configuration. Loading happens by opening the campaign URL in a `WKWebView`. For the configuration, the app uses `WKUserScript` to inject this global:

```
window.zoomCampaignSdkConfig
```

This arrangement comes from the integration model in `virtual-agent/ios`, a skill of the partner-built Zoom plugin found in Anthropic's knowledge-work-plugins GitHub repository.